**`scvi.data.heart_cell_atlas_subsampled()` as test data**

`scvi.data.heart_cell_atlas_subsampled()` loads the sample dataset that the scvi-tools environment setup reference in the bio-research plugin (GitHub repository anthropics/knowledge-work-plugins) uses to test an installation. The result is stored in a variable named `adata`, and the script prints `adata.shape` to confirm that the data loaded. This is the first step of the reference's quick test:

```python
import scvi
import scanpy as sc

# Load test dataset
adata = scvi.data.heart_cell_atlas_subsampled()
print(f"Loaded test data: {adata.shape}")
```